**Security Guidance**, the Anthropic plugin that has Claude review the code it writes in Claude Tag, is off by default. To turn it on, an admin adds it in one of two places: the **Skills and plugins** tab under **Claude's access** in **Organization settings > Claude Tag**, or a bundle's page, where it applies wherever that bundle applies. New Slack threads in the covered channels pick the plugin up. A thread that was already running keeps the plugins it began with, so a fresh thread is needed to see the change.